**Q: Some pitch templates have yellow boxes full of directions. I assumed the Pitch Agent's pitch-deck skill leaves those as they are, since they're part of the template. Correct?**

No. The skill's Content Mapping Reference (`slide-templates.md` in Anthropic's `anthropics/financial-services` repository) calls these instruction boxes: colored boxes of guidance text, often with a yellow background and white text. They tell you what to do, and the reference says they should be reformatted or removed in the final output. Output areas are different, because they are where the content actually goes, and the reference treats this as the key distinction. It also names two other forms of guidance that templates often include: placeholder text in [brackets], which marks what to replace, and example content, which is sample material showing the expected format.